**Tamai Ayumi and the Money Forward Cloud MCP Server**

Tamai Ayumi, a Staff Software Engineer at Money Forward, built the entire Money Forward Cloud MCP (Model Context Protocol) Server solo. Anthropic's case study quotes the engineer: "I built Money Forward's entire MCP Server in three months using Claude Code. It implemented my plans and reviewed code—essentially acting as my only colleague on the project. I couldn't have done it without Claude Code."